Do the Claude API charges in a company's own books agree with what Anthropic billed? Finance and accounting staff can check by pulling the organization's historical cost data with code and comparing it against their internal records. This task is called cost reconciliation, and Claude Console organizations can perform it with the Usage and Cost API. That API is legacy, so a newly built integration should use the Usage and Cost Analytics API (beta).